**Stream in the Zoom Video SDK for Web**

`Stream` is the media operations object of the Zoom Video SDK for Web. The API reference shipped with the partner-built Zoom plugin for Claude, in the anthropics/knowledge-work-plugins repository, places it at Level 2 of the SDK hierarchy, beneath the `ZoomVideo` module (Level 0) and the singleton `VideoClient` (Level 1). Its methods cover video, audio, virtual background, screen share and processors. An app obtains it with `VideoClient.getMediaStream()`, and that call must come after joining the session.

```typescript
const client = ZoomVideo.createClient();
// only after client.join(topic, token, userName)
const stream = client.getMediaStream();
```